Anthropic's Claude Managed Agents task set is an internal collection of 79 scripted agent tasks in eight areas, among them memory, multiagent and long-context work. Each task runs as a Managed Agents session in which the test answers every tool call. In three runs on October 8 and 9, 2026, Claude Haiku 5.5 passed 91% to 93% of attempts; Claude Haiku 4.5 passed 63% in one run on October 8. These rates depend on the grader, Claude Sonnet 4.6, which graded once and passed an attempt only when every line of the task's checklist was met.